**Zero data retention and Claude Managed Agents: eligible or not? I've heard both.**

For most setups the answer is no. Claude Managed Agents, currently a beta feature, is not eligible for zero data retention (ZDR), and an application that has to meet ZDR requirements cannot rely on it. You probably heard both answers because one exception exists: self-hosted Managed Agents under Legacy ZDR. That exception covers only that combination, so don't extend it to other deployments.

Sessions in Managed Agents are stateful resources. A session's transcript stays stored until you delete it, and finishing the task doesn't remove it. If you want a transcript gone, deleting it is a step that you have to take.